Before emailing support about a stubborn failure, a developer at a seed catalog business takes a screenshot of the terminal and wonders what else to attach. For Claude Platform's Compliance API, the item to include is the value of the `request-id` response header, so the client should log it on every failed call.

The rest of the failure follows the standard Claude API error format, so an existing parser can be reused. The status code is non-2xx, and the JSON body holds an `error` object with `type` and `message`:

```json
{
  "error": {
    "type": "permission_error",
    "message": "Missing required scopes. Got: ['read:compliance_activities'] Needed one of: ['read:compliance_user_data', 'read:org_audit']"
  }
}
```

Because `request-id` is a header, printing only this body loses it. One log line with status, `error.type`, `error.message` and `request-id` captures all four.